Dispatchers at a freight company watch an agent's replies appear word by word while it looks up shipments through tools. Two bugs land on the developer's desk: an occasional refusal that no backup model picked up, and usage charts crediting the wrong model.

Both are streaming pitfalls of server-side fallback, a beta on the Claude API and on Claude Models on Google Cloud (Anthropic managed), enabled with `server-side-fallback-2026-07-01`.

The unrescued refusals arrived while a tool-use block was open in the stream. The API doesn't retry those, so the agent's code retries the request itself and redeems the fallback credit.

The charts are wrong because they trust `message_start`. When a fallback happens partway through a stream, that event has already gone out naming the requested model. The correct value is `to.model` on the last `fallback` block.